**401 checks for direct-cloud connections**

A 401 error on a direct-cloud connection of the Claude for M365 Office add-ins (Bedrock direct, Vertex AI direct, or Foundry direct, where no LLM gateway sits in between) signals an invalid or expired auth token and calls for three checks. First, the user's Microsoft Entra ID account must be in the assigned group. Second, the account must be assigned to the enterprise application, if that application requires assignment. Third, the OIDC trust or OAuth client must be configured correctly.